**Q: Encryption details for Claude's saved logins? Algorithm, keys, who holds them.**

Every saved password is encrypted both in transit and at rest. At rest, the algorithm is AES-256-GCM. Each login gets its own key, and Anthropic holds that key. Usernames are encrypted as well, also with a key Anthropic holds, and Anthropic can see the site and username in either permission mode.

Logins set to "Ask every time" get a second lock: the password is additionally encrypted with AES-256-GCM under a key that your passkey unlocks and that Anthropic doesn't hold. Saved logins, which let Claude sign in to websites for you, are in beta and rolling out gradually on Pro, Max, and Ultra plans in the US.